**If I delete my `while response.stop_reason == "tool_use"` loop and adopt the Claude SDK tool runner, which bookkeeping code can go with it?**

Three pieces of your Python code become unnecessary. The `try/except` wrapping that turns a tool exception into an error for Claude goes away, since the runner wraps errors itself. The code that assembles `tool_result` blocks (the blocks that carry a tool's output back to Claude) goes too, because result formatting is internal. So does every `messages.append(...)` call, as the runner manages the conversation history. What stays is the tool functions, the initial user message, and one call to `client.beta.messages.tool_runner()`. Note that the runner lives under the beta messages client, so the entry point changes from `client.messages.create()`.